**A bare tool call and a bare answer: what happened to the reasoning?**

An assistant message that held `[thinking 1] [tool_use]` is read by the Claude API as `[tool_use]` alone, and a later one that held `[thinking 2] [text]` is read as `[text]` alone. The tool call and the reply remain, while the thinking blocks in front of them are gone. A new user text message causes this on models that strip earlier thinking, meaning they keep reasoning only for the turn in progress. Those defaults belong to Claude Haiku 4.5 and, where still served, Claude Sonnet 4, Claude Sonnet 4.5, Claude Opus 4 and Claude Opus 4.1.